`inferenceGatewayAutoModeServerChecks`, set to `false`, avoided a failure introduced for third-party (3P) deployments in Claude Desktop v6.28899.2 (2026-11-19). In that release, Auto mode requests on Gateway connections began to carry session details such as rules, folder paths, a user name and Git state. A gateway that refused those requests with a 401 or 404 made the turn fail. The workaround was temporary: it held only until Claude Code drops its built-in check.